**I thought prompt caching just made input cheaper. Why would cached tokens on Claude Opus 4.6 ever be billed above the normal input rate?**

Prompt caching bills writes and reads separately, and only reads are cheaper. On Claude Opus 4.6, regular input costs $5 per million tokens (MTok). Writing content into the cache costs more than that: $6.25 / MTok for a 5-minute cache write and $10 / MTok for a 1-hour cache write. Reading content from the cache costs $0.50 / MTok, a tenth of this model's base input price. For one million tokens, a 5-minute write followed by one read totals $6.75, compared with $10 for sending them twice as regular input. These rates belong to Claude Opus 4.6, and cache-read pricing differs on other Claude models.